A contractor building a quote generator for a window-cleaning franchise wants to start recording activity in the client's Claude Console organization on the Claude API. The **Compliance** page returns a page-not-found error, and the client asks whether something is broken.

The toggle he is after enables the Compliance API. Two checks come first, and they apply equally when the page loads without a **Compliance API** section:

1. Does his account have the admin role?
2. Is the organization free of a parent organization? A linked one without Enterprise Frontier Safeguards has nothing to turn on in Console.

When he is an admin and no parent exists, the organization might not be eligible for self-service enablement, which is offered to Claude Enterprise organizations and eligible standalone Console organizations. The next contact is the account team or Anthropic support at `support.claude.com`.